**Worked example: recalculating cost basis for two assets in TRES Finance**

A user of the TRES Finance plugin for Claude Code asks Claude to recalculate cost basis for two assets rather than for everything. The plugin's tres-cost-basis skill handles the request as follows.

Claude first checks that a cost basis strategy (the costing method, such as FIFO) is defined. The skill makes this a prerequisite, and if none is set the user has to choose one before anything runs.

A targeted run needs asset class IDs, which Claude finds by querying `assetBalance` or `assetClass`:

```graphql
query AssetClasses($limit: Int) {
  assetClass(limit: $limit) {
    results { id symbol name }
  }
}
```

Suppose the two assets have IDs 42 and 88. Claude passes `[42, 88]` as `assetClassIds` to the mutation that starts, or restarts, the calculation:

```graphql
mutation TriggerCostBasis($assetClassIds: [Int]) {
  triggerCostBasis(assetClassIds: $assetClassIds) {
    success
  }
}
```

Had the user wanted everything recalculated, Claude would have passed `assetClassIds: null` or left the argument out.

With `success: true` returned, Claude polls the `costBasisGetStatus` query about every 10 seconds and shows a brief wait message while the status is `IN_PROGRESS`. By the skill's estimate, small organizations typically finish in 10–60 seconds, and large ones can take minutes. Claude presents no results and offers no report downloads until the status reads `DONE`.

Results then come from `assetBalance`, not `organizationBalance`. The `assetBalance` query returns per-wallet asset rows, each carrying a nested `costBasis` field from `FifoCostBasisQuery`.